**No plugin checkbox on the Sentry form. Did I miss something?**

*A colleague told me Claude Tag's Sentry setup has a box for including the plugin, but I don't see one anywhere on my form.*

The form doesn't necessarily offer it. If the Claude Tag connect form for Sentry does show an option to include the Sentry plugin, leave it selected. If it doesn't, add the plugin yourself on the Skills and plugins tab of the Claude Tag admin settings (https://claude.ai/admin-settings/claude-tag?access=plugins). Either route is fine, but do get the plugin installed, since it's what lets Claude know how to call Sentry's API through the connector.